**Q: One of my clients wants a longer liability cap than our house position. Where does that go in a regulatory-legal matter file, and what else is in there?**

It goes under Matter-specific overrides in `matter.md`, the file that the matter-workspace skill of the regulatory-legal plugin (anthropics/claude-for-legal) writes for each matter. That heading records any deviation from the practice-level playbook that applies to this matter and only this matter. The template's own example is "LoL cap: client requires 24 months, not house standard 12."

The template has six sections: Parties (client and counterparty), Matter type with a one-line rationale, Key facts, Matter-specific overrides, Related matters and Notes on confidentiality. Key facts runs 2–5 sentences and includes what makes the matter different from the default playbook.